**ASAPP on Claude: language count?**

Sixty-one. Anthropic's case study of ASAPP, a company that uses Claude to power AI-driven customer service for contact centers, lists "61 languages supported without additional training" as one of its two headline figures. The qualifier matters: the claim is that this language coverage came with no extra training step. The other headline figure is a 25-40% improvement in core business metrics versus other AI models. The case study gives the total of 61 without listing the languages individually or naming the Claude model version behind the number.